When an organization changes its skill creation setting for Claude.ai, the change shows up in the activity feed of the Claude Compliance API at `GET /v1/compliance/activities`. The old state and the new state are given as `previous_value` and `current_value`, each of which can be true, false, null or left out. The record is one entry among the `updates` of a `ClaudeOrganizationSettingsUpdated` activity, and the `type` to match on is `"claude_ai_skill_creation_enabled"`.